Last spring, a game studio retired the account that its old build pipeline ran under. Hana, the studio's build engineer, now wants to look it up, but her Terraform listing of the organization's service accounts doesn't show it.

The cause is a default. Her listing uses the `anthropic_service_accounts` data source from the Anthropic Terraform provider, which is in public beta. Its optional Boolean argument `include_archived` decides whether archived resources are included, and it defaults to false. Hana never set the argument, so the archived account was left out of the read-only `items` list.

Setting it to true brings archived service accounts into the result:

```hcl
data "anthropic_service_accounts" "with_archived" {
  include_archived = true
}
```

For a listing that should leave archived accounts out, she can either omit the argument or write `include_archived = false`, since both have the same effect.